"The history is identical between turns, I dumped it and compared," says the author of a fitness-coaching app on Claude Haiku 5.5. The dumps came from the app's in-memory chat objects, yet the Claude API keeps dropping earlier reasoning.

Claude Haiku 5.5 has preserved thinking, under which a replayed `thinking` block stays valid only if the system prompt, tools and messages before it match what produced it. The comparison is made on the conversation as sent. A lossy round trip through the app's own message types counts as an edit, and a dump of those objects conceals that very re-serialization. Wherever possible, the recording point should move down to the HTTP layer: an SDK hook, a logging transport or a proxy, any of which sees the JSON body that actually leaves for the API.